# Reply to a colleague: moving a laptop MCP server to the MCP connector

Hi Dana,

You asked whether the Model Context Protocol (MCP) server that you run on your laptop can be plugged into Claude's MCP connector, the beta feature through which the Messages API talks to remote MCP servers. In its present form it can't. Your server communicates over STDIO, and the connector cannot connect to local STDIO servers directly. It needs a server that is publicly exposed through HTTP. Streamable HTTP and SSE both work as transports, so pick either.

Once the server has a public address, describe it with an object like this one:

```json
{
  "type": "url",
  "url": "https://example-server.modelcontextprotocol.io/sse",
  "name": "example-mcp",
  "authorization_token": "YOUR_TOKEN"
}
```

All four values are strings. You must supply `type`, `url` and `name`, while `authorization_token` is optional. For `type`, write `url`, since no other value is currently supported. Check the address too: it has to begin with `https://`.

That object goes in the request's `mcp_servers` array and covers the connection only. Which tools Claude gets is a separate matter, set by an MCP toolset in the `tools` array:

```json
{"type": "mcp_toolset", "mcp_server_name": "example-mcp"}
```

The string `example-mcp` ties the two halves together. Each server's `name` must be unique in `mcp_servers`, and exactly one toolset has to point to it through `mcp_server_name`. A server with no toolset breaks that rule, and so does a server with two.

Remember to send both the server definition and the toolset on every Messages API request that should use your server.

Best,
Ravi